Joe Tustin, Cyera's Principal Technologist for Applied AI, began bringing Claude Code from the company's R&D staff over to non-R&D employees after he joined. He said the challenge was education, framing it as "how do you get non-technical people in the terminal?" They learned to understand where they were in a file directory, he said, but they were scared to run commands and to connect to Snowflake through an API.